**Exact "finished" condition for Managed Agents dynamic workflows? Need it in Python and TypeScript.**

Put it in the `session.status_idle` branch of the loop that reads the Claude Managed Agents (beta) session stream. Here `open_runs` and `openRuns` hold the IDs of workflow runs that have started and not yet ended.

```python
if not open_runs and event.stop_reason.type == "end_turn":
    break
```

```typescript
if (openRuns.size === 0 && event.stop_reason.type === "end_turn") break loop;
```

Both halves must be true on the same idle event. An `end_turn` seen earlier, while a run was open, doesn't carry forward to the moment the set empties; wait for a new idle and test again. In TypeScript, `loop` is the label on the `for await` statement.